**Preserved thinking and the append-only history**

Preserved thinking, on the Claude API, ties each thinking block to the content that came before it in the conversation. The practical rule for a conversation that uses thinking is to let the `messages` history grow and leave existing entries as they are. New user questions, complete assistant responses and tool results all go on the end of the list. In the Python SDK that means calls such as this one, with no rewriting of earlier items:

```python
messages.append({"role": "assistant", "content": response.content})
```